String ids and `anthropic.ModelClaude*` constants are the two ways of naming a model in the Claude API Go SDK, and their coverage differs. A plain id such as `Model: "claude-opus-5-6"` works for every Claude model on every SDK version. The typed constants trail model launches, and a particular release may define them only for previous-generation models. Whether a model has a constant says nothing about whether it is the right choice, so that should not drive the selection.